A graduate student named Olga asks Claude Code to search her research project for a function name. The results include files that she doesn't remember seeing in earlier searches, and she wonders whether she broke something in her setup.

A change in Claude Code 2.1.334 can explain this. That release changed Grep, the search tool, to apply fewer ignore files in some sessions. An ignore file lists paths to leave out, so when Grep applies fewer of them, it can show files that those ignore files used to hide.

The change affects some sessions and not all of them. Olga can therefore see the extra files in a search on 2.1.334 or later without having edited any ignore file herself.